# Change review: a device policy rollout for Claude Desktop artifact apps

An IT team submitted this plan for restricting artifacts installed as apps (beta, Claude Team and Enterprise plans) on company computers:

```
Goal:    block full access for every account on company computers
Step 1:  deploy the full access key
         Windows: DWORD 0 in HKLM\SOFTWARE\Policies\Claude
         macOS:   false in com.anthropic.claudefordesktop, user-level profile
Step 2:  leave existing Claude values under HKCU
Step 3:  update Claude Desktop afterward
```

**The approach fits the goal.** Full access lets an app ask to run programs and to read, change, or delete files without asking each time. The organization setting for it holds only while the organization is selected in Claude, whereas device policy (MDM) keys reach all accounts on the machine, personal ones included. If the two disagree, the stricter wins.

**Step 3 must come first.** These keys require Claude Desktop 6.6395.0 or later on Windows and 6.6395.1 or later on macOS. An older Windows build that meets keys it doesn't know can turn off computer use.

**Step 2 breaks existing policy.** As soon as `HKLM` contains a Claude value, Claude ignores what is under `HKCU`. Move the existing values so that all Claude keys live in `HKLM`.

**The macOS profile level is wrong.** The domain is correct, but the key belongs in a computer-level profile. When both levels set a key, the computer-level value is the one used.

**A side effect is missing from the plan.** Any of these keys marks the computer as managed. Among other changes, users lose sight of the Release channel setting, and features such as WSL sessions turn off unless the team allows them. List the features to allow before deploying.